A webhook handler for Claude Managed Agents often has to decide whether an idle session is waiting for input or paused at its budget. The `session.status_idled` delivery cannot settle that, since it carries little beyond the type and IDs such as `data.session_id`. Retrieving the session doesn't answer it either, because a session object holds no stop reason. The answer comes from the session's event list: the most recent event of type `session.status_idle` has a `stop_reason`, and that value tells the handler why the webhook fired.